The operations screen at a bicycle-tour company shows an agent planning a week-long route. The lead agent's sentences appear as they are written, but the helper agent that drafts elevation notes stays silent until it finishes.

Claude Managed Agents (beta, header `managed-agents-2026-04-01`) behaves this way by design. Its live previews, called event deltas, follow the thread that a connection reads. In a multiagent session, the session-level stream previews the primary thread only, and a subagent's text is never cross-posted to it.

The fix is a second connection, opened to the subagent's own thread stream and opted in with `event_deltas[]`:

```text
GET /v1/sessions/{session_id}/threads/{thread_id}/stream?event_deltas%5B%5D=agent.message
```

Opt-in applies per connection, so the parameter on the session stream does nothing for this one. A connection opened after a model request has started gets no deltas for that in-flight event. Previews are best effort, and the buffered `agent.message` remains the record.